Before quoting yesterday's output in a staff meeting, a site director wants to know whether the numbers are fresh or were merely calculated recently from older data.

Two required timestamps on the pulse day record keep those ideas apart. The record is the daily per-site row that the morning plant pulse writes in the claude-for-manufacturing plugin, and both timestamps carry a time zone:

```yaml
run_timestamp: 2026-08-31T04:12:00-04:00
data_as_of: 2026-08-31T03:55:00-04:00
```

`run_timestamp` says when the record was computed. `data_as_of` gives the newest source refresh that the figures rest on. For her question, `data_as_of` is the field to read: here the newest refresh was at 03:55 and the computation ran at 04:12. The field may be null, but only when no source could be read at all.